Before uploading her crew's hours, a roofing contractor wants to know what kind of summary she would get back.

The timesheet intake reference of the payroll-prep skill, part of Anthropic's Small Business plugin, ends with a worked example. The sample company is Okonkwo Mechanical, week ending 3/15, with five on the crew and Gusto not connected. Ray uploaded a shared sheet of in and out times with breaks not deducted, and breaks were confirmed as 30 minutes unpaid, daily, not punched. A new apprentice, Dee, had joined, and Marcus had a 6:40 AM clock-in with no out.

The report read: "5 people, 214 hours readable, 1 shift with no clock-out (Marcus, Thursday), 1 new hire to confirm hours for (Dee, started 3/12)." It gives the headcount, the readable hours, the unfinished shift by person and day, and the new hire with a start date.